Send Events, in Claude Managed Agents on Amazon Bedrock, does more than deliver events to a session. If the session has no sandbox running, the request also tries to start one.

```
POST /anthropic/v1/sessions/{session_id}/events
```

One kind of request is exempt: when it holds only `user.interrupt` events, it makes no attempt to start the sandbox.